**Q: Suppose a Claude Tag session sets its own `Authorization` header, and my Bundle credential of type `bearer` also defines `Authorization`. Which one does the outside service get?**

The credential's header is the one sent. A Claude Tag Bundle credential with `bearer` auth sends fixed headers, and each of them replaces a header of the same name that the session sent. The session's own `Authorization` value is swapped out for the credential's on requests the credential is added to.

In the object returned by the Claude API's beta Update Bundle Credential endpoint, such a credential's `auth` looks like this:

```json
"auth": {
  "headers": [
    {
      "name": "Authorization"
    }
  ],
  "type": "bearer"
}
```